**Any website** and **All domains** are network options whose effect on the Claude Science virtual machine, which runs code on your own computer, depends on where you work. In a chat, they let the virtual machine reach only package sites, so list the specific sites you need instead. In a Cowork task, the same options open other sites too. Adding sites needs Claude desktop app version 19.9903.1 or later.